Setup is done, and Hannah, a junior associate at a small firm, is looking at five possible things to do with no sense of which to start with. The cold-start-interview skill of the legal-builder-hub plugin, in Anthropic's anthropics/claude-for-legal repository, gives Claude a first task to suggest: "Browse the registry and pick one skill that matches a current project — install it and see how the allowlist gate feels."

A registry is a GitHub source of community legal skills, and the allowlist gate is the check that a skill passes before it runs. Hannah would browse with `/legal-builder-hub:registry-browser` and install with `/legal-builder-hub:skill-installer`. If she doesn't want to choose, the suggestion includes an alternative: she can say what is on her plate and have Claude pick.